**A saved setting hasn't shown up yet**

Two minutes after adding a skill for the sales team, Gwen, the IT lead at a furniture maker, gets a message that nothing looks different in PowerPoint. She considers saving the setting again.

A short delay is normal. Her company manages Claude for Microsoft 365 from the Enterprise Admin Console, and a change made there usually reaches an add-in that's online within about 10 minutes. Gwen can ask the salesperson to wait that long. If the change still hasn't arrived, she asks the member to restart the Office app.

A changed connection is handled differently. In that case she asks members to select "Logout" and sign in again, which deletes their saved Outlook conversations and writing style. The exception is a new gateway address or header, which applies without logging out if the member's token still works.